**Claude Tag additions listed with Claude Code 2.1.352**

Claude Tag received two additions in the Claude Code 2.1.352 changelog. One is effort control in Slack: mentioning Claude with `!effort` and a level sets how hard it works in that thread. The other is path patterns for allowed domains in access bundles, which let admins allow only some paths on a domain. An example of the effort command:

```
!effort xhigh
```